`sessions.update()` acts as a session-local override when it changes `agent.tools` or `agent.mcp_servers` in Claude Managed Agents (beta). An agent is a persisted, versioned object, and a session is one stateful interaction that references it. The update touches the session alone. It creates no new agent version, and the new tools or MCP servers are not written back to the agent object. After adding an MCP server to one session this way, the stored agent still lists only the servers it had before.